While reviewing a workflow, a platform engineer notices that nothing in its configuration switches on the project's MCP servers. She wonders whether she has to add a switch herself, and whether she could turn it off.

With the Claude Code Base Action (`anthropics/claude-code-base-action`), which runs Claude Code in GitHub Actions, the decision is already made. The action always sets the `enableAllProjectMcpServers` setting to `true`, and its README gives the reason as ensuring that MCP servers work correctly. She has nothing to add to her `settings` input for this, and she should plan on the value being `true` in every run.

A related warning applies. The action enforces no trust boundaries, and Claude reads project-level configuration such as `.mcp.json` from the working directory. The caller is responsible for making sure that the directory and the prompt are trusted.